**Upgrade or apply: two paths after a model retirement**

Application developers and researchers were pointed in different directions on August 5, 2026. Developers were advised to upgrade to Claude Opus 5, since every Claude API request using the ID `claude-opus-4-1-20250805` began returning an error. Researchers who needed the older model could ask for ongoing access under the External Researcher Access Program. The event behind both routes was the retirement of Claude Opus 4.1.